Pulling closed work orders with actual cost, so that the `quote-build` skill has real cost history, is one bounded data flow and can be built. A request like "Connect our ERP" has no bounds and cannot. Narrowing a broad request down to a single flow, and doing so before examining how the system can be accessed, is Step 2 of `custom-connector` in the Claude for Manufacturing plugin.